Platform migrations and "plenty of side quests" are where reclaimed support time ends up at Impel, a maker of vertical AI for automotive dealers and OEMs. That time became available once triage agents built on Claude began checking open cases against account history and drafting resolution notes for the reps. The phrase about side quests comes from Britt DeJohn, Impel's SVP of Operations, in Anthropic's Impel customer story.